**Is the `anthropic-beta` header optional for MCP tunnel CA calls? (Claude Enterprise)**

*I assumed that holding a setup token was enough to call the tunnel certificate API. Do I have to add a beta header too?*

You do. Anthropic's tunnel certificate API is in beta, and the header is required whenever your own code calls it with a setup token:

```
anthropic-beta: mcp-tunnels-2026-06-22
```

The setup token is the 1-day or 7-day credential that an Owner or Primary Owner creates in claude.ai for a single tunnel, and it permits adding, viewing, and revoking that tunnel's certificate authorities (CAs). Your code would be talking to the same API that the setup component of the Claude Enterprise MCP tunnel stack uses when it adds its CA.